Hundreds of message calls per hour come from a library consortium's reading-suggestion bot, yet the developer filtering CloudTrail for control-plane activity on Claude Platform on AWS finds none of them. File uploads and batch jobs are missing from the same view.

The filter is on the wrong category. CloudTrail classifies each action as a Management event (control-plane operations) or a Data event (high-volume, data-plane operations). Inference, batch, model, file, skill, user profile, and usage and cost actions are all Data events. `CreateInference` for `POST /v1/messages`, `CreateFile` for `POST /v1/files`, and `CreateBatchInference` for `POST /v1/messages/batches` belong there.

If the consortium later adopts Claude Managed Agents, those actions are Data events too, with an exception: vault and webhook actions are Management events, because they hold secrets. The developer should look for the bot's traffic among Data events.